**Separating team traffic by cloud account in the Claude apps gateway**

An organization that wants each team's inference to land in that team's AWS account or Google Cloud project can arrange this in the Claude apps gateway. The administrator writes a separate upstream, meaning an inference destination, for each team and restricts it to the team's identity provider groups. A developer outside those groups is never sent there, not initially and not when another upstream fails over. The restriction is the upstream's `groups` list in `gateway.yaml`, which works once all gateway replicas run Claude Code v2.1.314 or newer.